Customers of a coffee roaster get a brew recommendation from a Claude-based assistant, and the developer wants the same question to yield the same grind setting on repeated tries. She has described the trend in a paragraph of notes because the figure fits nowhere in her per-case results.

That figure is inter-rep consistency, meaning agreement across repeated runs (reps). In eval hill-climbing, where a Claude app is improved in rounds against a fixed eval, it is an inherently aggregate metric, like anything computed across cases rather than per row. Such metrics go in `metrics.md` in the flow directory, the folder that holds the climb's record, as a table comparing each variant.

The full report viewer renders that table. The record then carries the comparison itself rather than only her prose account of it, and the table must be there before she recommends a variant based on consistency.